An operator for a localization service on Google Kubernetes Engine (GKE) deleted some agent sessions without archiving them and suspects their storage was never released.

In self-hosted Claude Managed Agents, the log of the dispatcher, which gives sessions their sandbox pods, can reveal sessions that appear deleted yet still have a volume:

```bash
kubectl -n cma logs deployment/cma-dispatcher --since=6m \
  | grep "could not check the claim's session" | grep "403 Forbidden"
```

The dispatcher writes these lines every 5 minutes, with the ID after `session_id`. If a session isn't listed, he waits 5 minutes and retries. If it's still absent, he queries directly:

```bash
kubectl -n cma get sandboxes -l anthropic.com/session-id=<session-id>
```

An empty result means the volume is gone. A listed sandbox means the next step is confirming the session is deleted before freeing anything. Non-GKE clusters use `sandboxclaims` in place of `sandboxes`.